**`/mcp` and deferred MCP tool definitions in Claude Code**

`/mcp` shows the MCP servers configured in Claude Code, and it is the command to run when you want to disable any you are not actively using. This trims overhead beyond what the default behavior already saves. By default, MCP tool definitions are deferred: only tool names and server instructions enter context until Claude uses a specific tool.

```text
/mcp
```